A developer maintaining an internal admin console for a restaurant-ordering company adds a "replace GitHub token" button for running agent jobs. She holds two identifiers, one for the job and one for the mounted code, and her first draft passes the job's identifier first.

The order is the other way round in the Claude Managed Agents Java SDK, which sits under `client.beta()`. The job is a session, and the mounted repository is a session resource. `sessions().resources().update(...)` takes the resource ID as its first argument. The session ID travels inside `ResourceUpdateParams`, from the package `com.anthropic.models.beta.sessions.resources`, through `.sessionId(...)`:

```java
import com.anthropic.models.beta.sessions.resources.ResourceUpdateParams;

client.beta().sessions().resources().update(repoResourceId, ResourceUpdateParams.builder()
    .sessionId(session.id())
    .authorizationToken("ghp_your_new_github_token")
    .build());
```

Here `repoResourceId` is the repository's resource ID. She can obtain it by calling `client.beta().sessions().resources().list(session.id())` and reading `.asGitHubRepository().id()` on the entry.